# Questions and answers about AI Fluency for Builders

**Who made the course?**
AI Fluency for Builders, offered on Claude Academy, came out of a partnership between Anthropic, the maker of Claude, and CodePath.

**What is CodePath?**
CodePath is a nonprofit. It is reprogramming computer science education with the goal of creating the first AI-native generation of builders.

**What informed the content?**
Research with engineers and product builders shaped it. That research looked at their actual needs, concerns and aspirations for adopting AI.

**How does it relate to AI Fluency: Framework & Foundations?**
The builder course builds on that one and adapts it to the builder context. Foundational concepts get only light coverage in AI Fluency for Builders, so anyone who wants to understand them more deeply should complete AI Fluency: Framework & Foundations first.

**If AI wrote the code, who is responsible for the product?**
The builder is. Diligence, one of the four competencies in the course's 4D Framework alongside Delegation, Description and Discernment, means taking full ownership of what you ship. That ownership starts with asking whether the thing should exist and continues past launch, to whether it is serving its users.

**What decision does Diligence come down to?**
Learners practice choosing among three calls: ship it, fix it or stop it.

**What protects a builder who makes that call?**
The course treats tests and feedback loops as the safety net.